**If I invent my own URI scheme for MCP resources, are there any rules, or does anything go?**

Custom schemes are always allowed, but they aren't free-form. The Model Context Protocol (MCP) specification version 2026-07-28 requires that a custom URI scheme MUST be in accordance with RFC 3986, the standard that defines URIs. It also has to take into account the guidance given for the standard schemes `https://`, `file://` and `git://`.

That guidance is often the reason to go custom in the first place. For instance, when a client cannot load a resource straight from the web and must read it through your server, the server SHOULD avoid `https://` and pick another scheme or define its own, even if the server itself downloads the content over the internet.